Building an internal dashboard for his university lab, Kwame wants a button that reactivates a switched-off Claude API key. He is unsure what the request needs: a JSON payload, the key's name, or something else.

The Claude API's Enable API Key endpoint asks for very little. It has a single path parameter, `api_key_id`, a string that holds the ID of the API key. Kwame puts that ID into the URL of a POST request:

```
POST /v1/organizations/api_keys/{api_key_id}/enable
```

The endpoint also accepts an `anthropic-version` header, a string that is optional; an example value is `2026-10-21`. The call turns a disabled key back on. Kwame's button should not be offered for archived or expired keys, which can't be reactivated, or for Admin API keys, which can be re-enabled only in the Console.